**Finding the block behind a rejected async tool request**

To locate the cause of a rejected Claude Messages API request with async tools, read the start of the error message. In most cases it gives the path of the offending block or field:

```text
messages.2.content.0: a `tool_result` can set `status: "running"`, or follow an earlier result of the same call, only when the call's tool is a custom tool that the request defines.
```

Here the problem sits in the third message, in its first content block. Claude has not been called when such a failure comes back, and the response is a 400 `invalid_request_error`.